Clearing out old sessions in self-hosted Claude Managed Agents leaves something behind in your database: the reviews from risk detection, the feature that flags risky sessions. They never expire by themselves, and session deletion doesn't touch them. To have reviews removed once they reach a certain age, give `risk_detection.retention_age` a value in the server's settings file and apply the change. Choose the value with care, because deleted reviews can't be brought back.